**What to ask the Google Cloud admins for**

Lena builds an inventory assistant for a furniture retailer. Her command for connecting the project to Anthropic stopped with “do not belong to a permitted customer”, and she needs to file a ticket that her admins can act on.

The error arises while linking a Google Cloud project in Claude Platform's Verification Portal, when a domain-restricted sharing policy allows IAM grants only to the organization's own members. Her route to a fix:

1. Find Anthropic's verifier service account, which the command itself names.
2. Ask the Google Cloud organization admins to let this project grant a role to that service account.
3. Run the command again.

The admins may reply that their policy can allow only whole organizations and can't single out one service account. In that case, Lena asks her Anthropic account team for the ID to allow.